**Who has to follow the cursor?**

A developer calling the Claude Enterprise Plugins API from PHP or cURL writes the paging loop personally: fetch a page, take its `next_page`, send that value as `page`, and continue until `next_page` is `null`. Developers using any other Anthropic SDK get this from the list iterators, which fetch onward whenever the cursor is set. CLI users get it too, except when they pass `--format raw`.